The Google Calendar listing in the Claude marketplace, which connects Google Calendar to Claude, provides nine tools. In the order that the listing gives them, they are:

- `create_event`
- `delete_event`
- `get_event`
- `list_calendars`
- `list_events`
- `respond_to_event`
- `search_events`
- `suggest_time`
- `update_event`

Seven of the nine names refer to events, while `list_calendars` and `suggest_time` are the two that do not.